Tool result modification is the ability to change a tool's output after the tool runner has executed it and before it returns to Claude. The tool runner is a beta helper in the Claude API SDKs that automates tool calls. Typical uses are transforming the output or adding metadata such as `cache_control`, which enables prompt caching on tool results. Availability depends on the language: Python and TypeScript let you edit the `tool_result` block, whereas C# and Go offer no hook for altering it.